Some experimental features and new model capabilities can be used on the Claude API before they are included in the standard API. The mechanism for that early access is the beta header. For instance, a developer who wants a Claude Managed Agents session to carry on a conversation during slow tool calls uses async tools, which are in beta and need the header `managed-agents-2026-04-01`.